The iOS Simulator pane in Claude Code Desktop displays whichever simulated device your app actually launched in. To test on a specific one, name it in your request, for example:

```text
run it on the iPhone SE simulator
```

Claude then targets that device when it builds and launches the app. The pane, which streams the device screen next to the conversation, is in public beta on macOS.